**Covering both shells and hook failures when blocking skill commands in Claude Code**

Two tools, `Bash` and `PowerShell`, run the shell commands that a skill injects while loading in Claude Code, so a blocking hook names both in its matcher as `Bash|PowerShell`. A hook can also fail or hit its timeout, and `onFailure: "block"` keeps the command from running in those cases. Both settings go on a hook for the `PreSkillShellCommand` event, available from Claude Code v2.1.332.

```json
{"matcher": "Bash|PowerShell", "hooks": [{"type": "command", "command": "${CLAUDE_PROJECT_DIR}/.claude/hooks/block-rm.sh", "args": [], "onFailure": "block"}]}
```